**Where `"priority"`, `"batch"` and `"fast"` appear in TypeScript Agent SDK usage data**

Token usage statistics in the Claude Agent SDK for TypeScript, typed as `Usage`, include two fields that can both read `"standard"` or `null`. Their remaining values tell them apart. The field that can also read `"priority"` or `"batch"` is `service_tier`, whereas the one that can also read `"fast"` is `speed`.

```typescript
function isFast(usage: Usage): boolean {
  return usage.speed === "fast";
}

function isBatch(usage: Usage): boolean {
  return usage.service_tier === "batch";
}
```